Readers scanning a hillclimb eval report from the Claude API skill need a quick way to tell real gains from fluctuation. The report offers two visual cues that come together, grey text and a "within noise" badge. Both say that the score is not significant when compared with the baseline, however attractive the number looks. In the underlying state, which follows schema v2, the cause is a `SplitScore` object with `significant: false`.